**Q: Half of our nonprofit works in Microsoft Office files and the other half in Google's apps. My understanding is that Claude can work inside both. Yes?**

Yes. Claude for Microsoft 365 works in Excel, Word and PowerPoint. A nonprofit could use it to turn a program budget into a board deck, or a draft grant report into a finished document, within the files the team uses every day. Claude for Google Workspace brings Claude into Docs, Sheets and Slides, where Anthropic's examples are building grant budgets, drafting appeals and updating board slides. Anthropic presents both products on its Claude for Nonprofits page.